A spend limit that doesn't appear for Claude Desktop users can result from one absent or badly formed amount field in the LLM gateway's `GET /api/oauth/usage` response. The five fields to check are `monthly_limit`, `used_credits`, `utilization`, `currency` and `is_enabled`, and none is optional. The currency is written as three capital letters, such as `USD`, and `is_enabled` has to be `true`. All five live in the `extra_usage` object:

```json
"extra_usage": {"is_enabled": true, "monthly_limit": 50000, "used_credits": 27140, "utilization": 54, "currency": "USD"}
```